**Q: In my desktop driver's `close()`, I shut down the VNC connection and then call `super().close()`, the way I usually order teardown. Any problem with that?**

Reverse the order. In a subclass of `BetaAbstractComputerToolset20260801`, the base class for the beta computer toolset in the Anthropic Python SDK, `super().close()` waits for calls in flight. Call it first, and close your backend only after it returns. The constructor has a matching duty: pass the toolset's options on to the base class with `super().__init__(**options)`.

```py
class MyDesktop(BetaAbstractComputerToolset20260801):
    def __init__(self, backend, **options):
        super().__init__(**options)
        self.backend = backend

    def close(self) -> None:
        super().close()  # first: it waits for calls in flight
        self.backend.close()
```